**v1a badges in the MCP Inspector's occurrence log**

**v1a verified**, **v1a failed**, **v1a absent** and **v1a not checked** are the badges that the MCP Inspector web client attaches, in the occurrence log, to each Events webhook delivered to its receiver. They report on the server's ed25519 `v1a,` signature and are informational. Authority remains with the `v1,` HMAC over the signing secret the Inspector generated, so no delivery is refused for its `v1a,` result. Egress IP ranges from the Server Card are displayed without being enforced.